Users of Claude Code in a terminal can be asked to sign in again during a Claude Desktop migration from a cloud provider to Claude Enterprise, even those who stay with the cloud provider. The prompt appears because terminal Claude Code no longer uses the organization's Claude apps gateway. That follows from one of the migration steps, in which the administrator deletes both gateway keys, `forceLoginGatewayUrl` and `forceLoginMethod`, from Claude Code's managed settings.